**Ten agents for medium, small by default on Pro**

Ten agents, down from 15, became the guideline for a medium-sized run in Claude Code on September 14, 2026. The same release, 2.1.271, gave users on Pro plans small as their default size. Both the agent-count guideline and the Pro plan default belonged to one feature, the size setting for Claude Code's dynamic workflows.